**Q: I heard the scientific-problem-selection meta-framework explicitly ranks honesty above optimism. True?**

True. Skill 9, the meta-framework in the bio-research plugin of Anthropic's knowledge-work-plugins repository, lists ten key principles, and each prefers one approach to another. Honest over optimistic is the seventh, on the grounds that rigor protects against wishful thinking. The full list runs:

1. Systematic over ad hoc
2. Iterative over linear
3. Documented over mental, because writing forces clarity
4. Integrated over fragmented
5. Living over static
6. Thoughtful over fast
7. Honest over optimistic
8. Prepared over surprised
9. Flexible over rigid
10. Passionate over obligatory